Data separated by pipe or tab characters on a slide cannot be edited as a table by the person who receives the deck, will shift out of alignment when fonts change, and signals amateur work. Those are the objections that the Pitch Agent's pitch-deck skill raises, and it concludes that such layouts have no acceptable use in a pitch deck. The position is stated in the skill's PowerPoint XML Reference in the GitHub repository anthropics/financial-services.